A sales operations specialist wants rep activity for the entire company over the past eighteen months, with no single team picked out. Two rules in the Common Room plugin's roi-attribution skill shape how Claude queries `commonroom_query_analytics` for this.

First, the `filters` of every call need `personaIds` or `memberIds`. To cover the whole workspace, the skill has Claude call `list_objects` with objectType `Persona` and use every id whose `parentId` is null.

Second, a time window spans at most one year, so eighteen months is longer than one window allows. Each window is given as `start` and `end` with the user's UTC offset, along with `timeZone`. A start value looks like this:

```
2026-09-01T00:00:00-04:00
```